**The `agent` object inside a session thread**

`agent` is a field of each thread in the example response of List Session Threads (Claude API, Managed Agents beta). It has `type: "agent"` and an `id` prefixed with `agent_`. It contains `name`, `description`, `system`, `version`, `execution_identity`, `mcp_servers`, `skills`, `tools` and `model`. This excerpt shows two of the nested objects:

```json
{
  "execution_identity": {
    "type": "service_account"
  },
  "model": {
    "id": "claude-opus-5-5",
    "effort": {
      "type": "low"
    },
    "inference_geo": "inference_geo",
    "speed": "standard"
  }
}
```